# Participating in the Model Context Protocol Project

The Model Context Protocol (MCP) roadmap sets out the priority areas that the Core Maintainers and Working Groups are driving for the next specification release. In the version last updated 2026-11-16, each priority area either has a Working Group behind it already or has one forming around it. The Agent Identity WG and the Core Primitives WG, for example, were both listed as forming during that roadmap period. All of the areas have room for more contributors. The roadmap reflects current thinking rather than firm commitments, so priorities may shift.

There are four ways to take part:

1. Join a Working Group (WG) or Interest Group (IG).
2. Propose a Specification Enhancement Proposal (SEP), or comment on one.
3. Start an experimental extension.
4. Contribute directly.

The first route, group membership, begins in two places: the Working and Interest Groups page in the MCP documentation, and the MCP community channels.

Working Groups also matter to the second route. A person thinking of writing a SEP is advised to identify the priority area it belongs to, raise it with the relevant Working Group, and bring that group's support with the proposal. SEPs that have a Working Group behind them and a clear line to the roadmap move fastest. Each priority area additionally names its responsible Core Maintainers, whom anyone interested in contributing can reach on Discord.